**Q: Experienced designer here. What are Claude Design's shortcuts for clipboard, grouping, flipping, zoom, and guides?**

These are the Mac keys in the Claude Design editor; on Windows, press Ctrl wherever Cmd appears.

- **Copy, paste:** Cmd+C, Cmd+V
- **Cut a layer:** Cmd+X
- **Group, ungroup layers:** Cmd+G, Cmd+Shift+G
- **Flip horizontally, vertically:** Shift+H, Shift+V
- **Select all:** Cmd+A
- **Zoom in, zoom out:** Cmd+Plus, Cmd+Minus
- **Fit to the window:** Cmd+0
- **Show or hide layout guides:** Shift+G

The flip and guide shortcuts are identical on both platforms. If you cut from the properties panel's list of layers, the cut takes what's selected on the canvas, so press Return (Enter on Windows) on the row you want beforehand.